**Questions and answers about finishing "AI Capabilities and Limitations" on Claude Academy**

*Where is the course offered, and how many lessons does it have?*
"AI Capabilities and Limitations" is a Claude Academy course, available at academy.claude.com. It has 13 lessons.

*I have just reached "Try It Out: Next Token Prediction". How much time should I set aside for it?*
Claude Academy gives that lesson a listed duration of 5 minutes. It is Lesson 5 of 13, so four lessons come before it and eight come after it.

*Does the course stop once the core topics are covered?*
No. The last core topic is Steerability, whose section ends with "Try It Out: Steerability". A further section named "Putting it all together and next steps" follows, and it includes two more lessons.

*What are those two lessons called?*
"When Properties Collide" comes first, and "Next Steps" comes second. Both are placed after all four core topic sections, which cover Next Token Prediction, Knowledge, Working Memory and Steerability.

*Is there a quiz?*
Yes. The course ends with a Course Quiz, which appears in the outline after "Next Steps".

*Does the course have a badge?*
It does. A completion badge is the final item in the outline of "AI Capabilities and Limitations", listed after the Course Quiz.